**URL for revoking an Enterprise Admin API key**

*Asked:* We've moved our member-sync script onto a fresh key for our Claude Enterprise organization. The retired one starts with `sk-ant-api01-` and was created in claude.ai. Is there a direct link for getting rid of it?

*Answered:* Yes: https://claude.ai/admin-settings/api-access. What you hold is an Enterprise Admin API key, the credential a program uses to manage or report on a Claude Enterprise organization, and that link is the API settings page where such keys are deleted. Without the link, sign in to claude.ai, open **Organization settings**, and choose **API**. Confirm first that the script's calls succeed with the new key, since deletion is meant to come last. The Claude Console's Admin keys page is for the other kind, Console Admin API keys.